Makebox Pinterest is the connector included in the MakeBox for Pinterest plugin, which is listed in the Claude marketplace. It connects to pin.makebox.ai. The connector's name differs slightly from the plugin's: it is written "Makebox Pinterest", with a lowercase b and without the word "for". The plugin that contains it creates, publishes and schedules Pinterest Pins from Claude.